**Leave the token out**

Lena, a platform engineer at a travel agency, has captured the credential that Claude presented in a failed request. She assumes that pasting it into her message will help Anthropic diagnose the failure faster.

It shouldn't go in the message. For problems with Claude Tag's **Federated agent access**, which connects Claude to a gateway, AWS role, Google Cloud identity, or authorization server, never send a token itself to Anthropic. Anthropic's logs record why a token was refused or not issued, and the time of the request plus the connection name are enough to find the entry.

If no troubleshooting entry resolves the problem, Lena sends her Anthropic account team the organization name, the channel, the time with its time zone, the error text Claude reported, and the relevant record from her own logs.